**For a whistleblower matter, the claude-for-legal checklist just looks at the retaliation and skips whatever the employee originally reported, doesn't it?**

No, it covers both. The whistleblower sources checklist in the internal-investigation skill of Anthropic's claude-for-legal employment-legal plugin lists records related to the underlying allegation, described as "the thing complainant blew the whistle on", alongside records of any adverse action taken against the complainant after the protected activity.

The checklist also calls for the complainant interview and the original complaint or tip, in written form if it exists. Interviews of decision-makers, meaning those who made the adverse action decision, have their own item, and a further item covers respondent and decision-maker interviews. Email and messaging review focuses on the decision-makers during the relevant timeframe.